# Text-Layer PDFs Versus Scans and Office Files in Contract Reasoning

Contract Reasoning, part of Anthropic's experimental Claude for Healthcare plugin, reads every contract in parallel, tool-less extraction passes, with reader agents picking up what the passes cannot complete. Cited findings go into a local SQLite database, and the answer is built from them. According to the skill's README, each claim's quote was verified against the source document when it was recorded. Extraction is handled by the local MCP server bundled at `servers/documents/src/index.mjs`, which owns the database and routes all reads and writes through typed tools. What it needs depends on the file type.

| | Text-layer PDF | Scanned PDF | DOCX, XLSX, PPTX |
|---|---|---|---|
| Needs liteparse | No | Yes | Yes |

Liteparse (`@llamaindex/liteparse`) is the skill's only OCR-capable extractor. On a scanned page `pdftotext -layout` was measured returning 0 characters, so a scan without liteparse is marked unreadable and vanishes from all answers. Installing it takes `cd <plugin>/servers/documents && npm install`, which uses the public npm registry pinned in the server's `.npmrc` regardless of the global npm settings. The `extractor` value shows whether the server located liteparse through `$LITEPARSE_PATH`, its own `node_modules`, or a `lit` command on the PATH.

Scans differ in network use too. The server makes no network calls of its own, but liteparse's OCR downloads a tesseract language file on first use.

They also differ in cost on remote hosts. In Claude Cowork's cloud sessions or containerized runners, small CPU allocations make OCR take hours instead of minutes, and wiped filesystems mean any corpus is parsed afresh each session. The README therefore says to run the skill locally, where parsing happens once, is cached by content, and later questions begin instantly.